**sec-default: launcher and policy-location variables**

Claude Code's built-in `sec-default` mod refuses a person's plugin (one in the user tier) two further kinds of environment change beyond the variables set in managed `env`. Where policy names a launcher, the launcher's variable cannot be set or unset. Separately, on every build and whatever managed settings hold, the mod refuses writes of the nine variables that move where policy and sign-in are read from. The stated reason is that a write of one of those nine would point a later load or launch at another policy.